Projects running `claude-opus-5`, `claude-opus-5-5`, `claude-opus-5-6`, `claude-fable-5`, `claude-fable-5-1`, `claude-fable-5-2`, `claude-mythos-5`, `claude-mythos-5-1`, `claude-mythos-5-2`, `claude-sonnet-5-5`, `claude-sonnet-5-6` or `claude-haiku-5-5` are on a model supported for SDK-managed retries of refusals. The developer supplies a list of models, and the SDK resends a refused request to them. On Claude Platform this capability is called client-side fallback, and it is currently in beta.